A company whose staff share one verified domain but authenticate through two or more SSO applications can route that domain through all of them and control who sees each one on the Claude sign-in page. Only sign-in is affected: data isn't separated, and the child organization someone ends up in isn't determined by this setup. The capability is called split domains. It's available in beta on Enterprise plans and Claude Platform, and only to parent organizations that are enrolled in centralized management.